# Deciding Whether to Use the Virtual Agent Campaign Web and Mobile Wrapper

The Zoom plugin is a partner-built Claude plugin for planning, building and debugging Zoom integrations, kept in the GitHub repository anthropics/knowledge-work-plugins. One of its use cases, "Virtual Agent Campaign Web and Mobile Wrapper", is written for teams that want a single Zoom Virtual Agent campaign strategy to cover both a website and native mobile wrappers. A wrapper here is an Android or iOS app that holds the campaign in a WebView container, which displays web content inside the app.

## Three questions to ask

The use case names three situations that it fits. Each can be put as a question:

1. **Is a campaign-based web embed already running, and does mobile need to behave consistently with it?**
2. **Does the native app need callbacks for exit or for support handoff, while the bot logic stays on the web?**
3. **Does the team want to avoid rebuilding the bot UI natively on each platform?**

A yes to one of these questions matches a situation that the flow was written for.

## Which skills to follow

Once the flow is chosen, the plugin lays out a skill chain, meaning an ordered list of its skills to work through:

1. virtual-agent
2. virtual-agent/web
3. virtual-agent/android or virtual-agent/ios
4. contact-center

Only the third position offers a choice, between the Android skill and the iOS skill. The root virtual-agent skill opens the chain, the web skill precedes either mobile skill, and contact-center closes it.